A team considering a Mythos model on Amazon Bedrock's `bedrock-mantle` endpoint should not assume the open access that applies to Claude Sonnet 5 or Claude Haiku 4.5. The endpoint does serve Claude Mythos 5 as `anthropic.claude-mythos-5` and Claude Mythos 5.1 as `anthropic.claude-mythos-5-1`, but availability of each is limited. The access status recorded for the pair reads "Active (verification required)".